# End-of-Semester Handoffs in Claude for Law School Clinics

Law school clinics are places where students, supervised by clinical professors, give free legal services to people who cannot afford representation. The students turn over every semester, so an active case may pass from a departing student to a new one. Claude for Law School Clinics, the `legal-clinic` plugin in Anthropic's claude-for-legal GitHub repository, handles that passage with written handoff memos.

These memos live in the plugin's `handoffs/` directory. The directory has one folder for each semester, and each folder holds one handoff memo for every active case.

Two commands sit on either side of the transition. The first, `/legal-clinic:semester-handoff`, writes the memos. The professor runs it, or departing students run it on their own cases, roughly one to two weeks before the semester ends. Its output is a memo per case together with a summary. The second, `/legal-clinic:ramp`, belongs to the incoming cohort, who run it when the next semester begins. `/ramp` brings up the handoff memos for the cases each new student has been assigned, which is how students come to read about the cases they inherit.

The memos are not discarded once the new cohort has read them. They remain on disk, and the older ones have two uses: they form the clinic's own record of case transitions, and they let a student look back at how a case evolved across semesters.

Like every output of the plugin, a handoff memo is a draft for student analysis and attorney review.